**`/claude-api prompt-audit` and `/claude-api harness-audit` in Claude Code**

Both subcommands of Claude Code's bundled `/claude-api` skill look for material written for older models, and both propose their fixes as a diff. `prompt-audit`, in v2.1.221 or later, flags such instructions in your prompts, skills and tool descriptions. `harness-audit`, in v2.1.335 or later, flags context management and other agent harness code.

```text
/claude-api prompt-audit
/claude-api harness-audit
```